**Q: My understanding is that an MCP app widget shouldn't hard-code pixel sizes, since the host reports the available space and even whether the device has touch. Have I got that right?**

You have. The host context in `@modelcontextprotocol/ext-apps`, read with `app.getHostContext()` after `connect()` or delivered to `app.onhostcontextchanged`, includes three layout and device fields. The `build-mcp-app` skill in Anthropic's `mcp-server-dev` plugin explains their uses. Size your render to `containerDimensions.{maxHeight,width}` instead of hard-coded pixels. Check `deviceCapabilities.touch` to switch hover-only affordances over to tap, using `pointerdown`. Apply `safeAreaInsets` as padding for notches or the composer overlay.